**Besides funding, zoning, and plan search, what other tools are on the Maryland Community Compass MCP server?**

The Maryland Community Compass MCP server also has a group of lookup tools and several utilities. The lookups include `lookup_parcel`, `lookup_environmental`, `lookup_historic`, `lookup_natural_resources`, `lookup_vacancy_notices`, and `lookup_neighborhood_indicators`. Among the utilities are `geocode_address`, `get_statistics`, `list_filter_options`, and `get_data_sources`. These ten belong to a set of more than 20 read-only tools that let Claude answer questions about any Maryland address, parcel, or geography. Calling them takes no authentication, though the requests have to come from a US-based network.